`Speed.Fast` turns on fast mode in the Claude API C# SDK. Assign it to the `Speed` property of `MessageCreateParams` and send the request through the non-beta `client.Messages.Create` method. The example below uses the model `claude-opus-5-5` with `MaxTokens = 4096`. Non-beta request types, including `Speed`, live in the `Anthropic.Models.Messages` namespace.

```csharp
var response = await client.Messages.Create(new MessageCreateParams {
    Model = "claude-opus-5-5", MaxTokens = 4096,
    Speed = Speed.Fast,
    Messages = [new UserMessageParam { Content = "Hello" }],
});
```